**How to stream a request with tools in the Anthropic Python SDK**

To stream a Claude Messages API request that offers Claude a tool, define the tool and hand it to the `client.messages.stream` helper.

1. Describe each tool with a `name`, a `description` and an `input_schema`, the schema for its parameters.
2. Pass the list as `tools`, together with the model, `max_tokens` and `messages`.
3. Read `stream.text_stream` to print text as it arrives.

```python
client = anthropic.Anthropic()

tools = [
    {
        "name": "get_weather",
        "description": "Get the current weather in a given location",
        "input_schema": {
            "type": "object",
            "properties": {
                "location": {
                    "type": "string",
                    "description": "The city and state, e.g. San Francisco, CA",
                }
            },
            "required": ["location"],
        },
    }
]

with client.messages.stream(
    model="claude-opus-5",
    max_tokens=1024,
    tools=tools,
    tool_choice={"type": "any"},
    messages=[
        {"role": "user", "content": "What is the weather like in San Francisco?"}
    ],
) as stream:
    for text in stream.text_stream:
        print(text, end="", flush=True)
```

Underneath the helper, the response can consist of several content blocks, one after another. An example `claude-opus-5` response to this request starts with a `text` block at index 0 reading "Okay, let's check the weather for San Francisco, CA:", then moves to a `tool_use` block at index 1. A separate `content_block_start` event opens each of them.

Because that response finishes on a tool call, its `message_delta` event reports `"stop_reason": "tool_use"` along with `usage.output_tokens`, and `message_stop` comes last. Run tool calls only when the stop reason is `tool_use`.

One option changes how arguments are delivered. Tool use supports fine-grained streaming of parameter values, which you turn on tool by tool with `eager_input_streaming`.